**Does lifting a pause make the agent start working by itself?**

For the agent's own sessions on a self-hosted Claude Managed Agents server, usually some input is needed first: they hold until a message arrives or an open call gets its answer, unless one of their workflow runs ends. No such wait applies where another agent delegates to this one as a subagent. There, the work can run immediately after the unpause, through a coordinator's session.